An aircraft-maintenance assistant routes every request through a small proxy that strips old manual excerpts and old reasoning from the message list. One setting controls both, so the team cannot trim excerpts hard while leaving the reasoning intact.

Server-side context editing, in beta on the Claude API, moves this job into the API. The edits are applied before the prompt reaches Claude, while the application keeps its full, unmodified history and has nothing to sync.

There are two strategies, and each can be configured independently:

- `clear_tool_uses_20250919` is tool result clearing, which removes older tool results such as the manual excerpts.
- `clear_thinking_20251015` is thinking block clearing, which manages `thinking` blocks from earlier assistant turns.

Strategies are listed under `edits` in the `context_management` parameter, and the request must carry the beta header `context-management-2025-06-27`. The team can therefore tune excerpt clearing separately from how much thinking is preserved.